**Worked example: a tool that makes and posts social media videos with Claude**

Suppose a team is building a social media marketing tool that creates short videos and publishes them. One enormous prompt describing the whole process is a poor fit, so the team uses a chaining workflow: the big task is cut into smaller subtasks that run in sequence, with the work spread over several focused requests to Claude.

The chain has six steps, in this order:

1. Find related trending topics on Twitter.
2. Select the most interesting topic (Claude).
3. Research that topic (Claude).
4. Write a script for a short-format video (Claude).
5. Create the video with an AI avatar and text-to-speech.
6. Post the video to social media.

Claude carries out three of the six steps: selection, research and scriptwriting. Gathering the trends, producing the video and posting it are not Claude requests. A chain does not require every link to be a call to Claude, and non-LLM processing, meaning work done without a large language model, can optionally sit between any two tasks.

The gaps between steps are also where the team can inspect what Claude returned. After step 2, ordinary application code could confirm that the selected topic really appears in the list gathered in step 1. After step 4, it could confirm that the script is not empty before video creation begins. Wanting to process or validate outputs between steps is one of the standard reasons to choose chaining, along with the need to stay focused on particular aspects of a larger job.